A developer maintains an accounting Model Context Protocol (MCP) server that asks the client's model to explain invoices. For that one step the model needs a small currency-conversion helper. He assumes that he must register the helper as a regular tool of his server, and he dislikes adding it to the list for such a narrow purpose.

Registration is unnecessary. In MCP Sampling, where a server requests an LLM generation via the client, the definitions in a request's `tools` array are scoped to that sampling request and do not need to correspond to registered tools. He can define the converter only in the request that needs it.

The client must have declared the `sampling.tools` capability before the server sends such a request. Because Sampling is deprecated as of protocol version `2026-07-28`, his existing server SHOULD also move to a direct LLM provider integration.